**Q: Self-serve Claude Enterprise. Where do I top up, and who's allowed?**

Go to Organization settings > Usage. After your self-serve Claude Enterprise plan is set up, additional usage credits (the prepaid balance that your organization's usage draws from) can be bought there at any time, so you don't need to wait for the balance to run out. Three kinds of people can make the purchase: Owners, Primary Owners, and anyone in a custom role whose Billing permission is set to "Can manage". If you hold none of these, ask someone who does. Buying ahead matters, because usage stops when the credits run out.